A postdoc is building an imaging method that only a handful of well-funded labs could ever run, and she wonders whether so small an audience makes the work unimportant. Anthropic's knowledge-work-plugins GitHub repository has a worked example that fits her case. The bio-research plugin's scientific-problem-selection skill includes "Skill 3: Optimization Function Selection," in the file `references/03-optimization-function.md`, which helps scientists decide how a project should be evaluated. It rates cryo-EM tomography under the technology development framework, which has two axes. On the "widely used" axis the technique scores LOW, because it is complex, expensive and specialized. On the "critical" axis it scores VERY HIGH, because it generates data that is impossible to get otherwise. She can score her own method on the same two axes, breadth of use and criticality, and give each its own reasons.